**`state` on `anthropic_telemetry_destination`**

`state` is a read-only attribute of the `anthropic_telemetry_destination` resource in the Anthropic Terraform provider, which is public beta software. The resource represents an OpenTelemetry destination, an OTLP/HTTP endpoint to which workspace spans are exported. `state` reports whether that destination receives deliveries, and it has two nested attributes:

- `state.enabled`
- `state.disabled`

Terraform does not change `state`. If the API disables a destination, it can be enabled again through the Console or the API.